**What ZDR for Claude Code rules out when linking GitHub**

Zero data retention (ZDR) for Claude Code does not allow Anthropic to store an organization's GitHub connection. Linking the Claude GitHub App to a Claude organization depends on Anthropic storing exactly that connection, so the two are incompatible. The resulting block comes from ZDR itself and has nothing to do with the permissions anyone holds on GitHub.